**Dictation on the Claude Mobile Apps: From Speech to Prompt**

Dictation is a feature of the Claude mobile apps that lets a person say a prompt aloud rather than type it. A prompt is the message a user sends to Claude, and dictation offers a second way of producing that message.

The feature works by conversion. The user speaks, the spoken words are turned into text, and the resulting text is what prompts Claude. Claude is prompted with that text as if the user had typed the words out.

Because of this conversion step, a dictated prompt exists in two forms: an audio recording of the user's speech and the text produced from it. For Anthropic's commercial products, such as Claude for Work and the Anthropic API, the two forms are handled differently:

| Form of the prompt | What Anthropic does with it (commercial products) |
|---|---|
| Audio recording | Deletes it after the speech input has been converted to text |
| Text of the chat | Retains it in accordance with Anthropic's retention periods |

The deletion of the recording therefore does not remove the words that were spoken from the conversation. Those words remain as chat text, and the length of time for which that text is kept is governed by Anthropic's retention periods.

The handling shown in the table is stated for commercial products. It should not be read as a description of consumer accounts, which Anthropic's Privacy Center covers separately.